An accountant's team has a plugin with a month-end summary skill, a hook and a reviewer sub-agent. It all works in tasks, but when she tries it in a quick conversation, only parts of it respond.

In Chat in Claude Desktop on third-party (3P), each part has its own rule. User-created skills and skills from organization plugins, plugin marketplaces and user-added plugins are available, including as slash commands, in Claude Desktop 1.44121.4 or later. A skill that runs scripts also needs advanced file analysis, the option that lets Claude run code in a local sandbox. Hooks from those plugins run in chats as they do in tasks, in version 1.52386.0 or later. Plugin sub-agents do not run in Chat.

She should check her app version, confirm that advanced file analysis is on if the summary skill runs a script, and not expect the reviewer in Chat.